**Narrowing the results on the server**

A data engineer at a retailer downloads activity for every Claude chat project, then discards most rows in a script, because the manager only cares about two employees in one project. The `filter[]` parameter of the Claude API's Get Chat Project Usage endpoint scopes the results instead. The endpoint needs a Claude Enterprise plan and a `read:analytics` API key.

Each entry has the form `dimension:value`, for example `filter[]=rbac_group_id:{id}`. The supported dimensions are `project_id`, `rbac_group_id` (an access group) and `user_id`; any other dimension returns 400. Repeating the parameter means OR within a dimension and AND across dimensions, up to 100 entries. The request below, with placeholder ids, selects either of two users within one project.

```bash
curl -G https://api.anthropic.com/v1/organizations/analytics/apps/chat/projects \
    -H "Authorization: Bearer $ANTHROPIC_API_KEY" \
    -d 'date=2026-03-05' \
    --data-urlencode 'filter[]=user_id:user_...' \
    --data-urlencode 'filter[]=user_id:user_...' \
    --data-urlencode 'filter[]=project_id:claude_proj_...'
```